**Can I turn on thinking titles and still get the thinking summary alongside them?**

No, the titles take the place of the thinking summary. With `display: "titles"`, Claude Sonnet 5.6 can stream short titles that state what it's working on, which your interface can show as progress. The summary is what you get with `display: "summarized"`.

For a live progress indicator on Claude Sonnet 5.6, titles suit the job, since that model returns each summary only after the reasoning ends. Thinking titles are in beta, and they aren't exclusive to this model: the beta covers Claude 4 and later models.